**With `allowManagedPermissionRulesOnly` on, is there any allow rule a developer can still use to loosen the Claude Code sandbox?**

Yes, two kinds of allow rule can still widen the sandbox even when that key is set in managed settings.

The first is `WebFetch(domain:...)` rules. You can stop these by setting `allowManagedDomainsOnly` to `true`, which lives under `sandbox.network`:

```json
{
  "allowManagedPermissionRulesOnly": true,
  "sandbox": {
    "network": {
      "allowManagedDomainsOnly": true
    }
  }
}
```

The second is `Edit` rules. The ones in a developer's user settings or in a file passed with `--settings` can't be locked out, so that gap remains even after you deploy both keys shown above.